The opening tags are absent from Claude's generated text when the developer has already written them. Consider a user turn holding an XML report template and an `Assistant` turn that starts with `<report><summary><metric name=`. What Claude produces next picks up mid-tag:

```xml
"total_revenue">$842,567.00</metric>
        <metric name="units_sold">15,238</metric>
```

Claude continues from the end of the supplied text without restating it. Supplying that text is called prefilling, here combined with an XML template. The combination works only on models that support prefilling; Claude Mythos Preview and Claude 4.6 and later models do not.